A colleague has handed the lead developer of a museum audio-guide app the ARN of a freshly created AWS KMS key. He opens the Data retention page in the Claude Console and finds nowhere to enter it.

On Claude Platform on AWS, customer-managed encryption keys (CMEK) are added in the **Encryption keys** section of that page. He signs in to the Claude Console through AWS, and when the section is missing he selects **Organization** from the dropdown menu at the top. He clicks **Add key**, types a **Display name**, supplies the key in **KMS key ARN**, and clicks **Add**. He needs the **Admin** role, and his IAM principal needs `aws-external-anthropic:AssumeConsole` to sign in and `aws-external-anthropic:RegisterKey` to add the key. A team that prefers automation can script adding and attaching the key through API endpoints instead of the Console.